Dmitri's meeting timer works perfectly when he opens its address in a normal browser tab. Launched from inside Zoom, it refuses to load, and he can't see why.

One thing to check is the `frame-ancestors` directive of the Content Security Policy (CSP) header. The Zoom Apps security guide in the partner-built Zoom plugin (anthropics/knowledge-work-plugins) marks this point as critical: `frame-ancestors` is what allows Zoom's embedded browser to load a Zoom App, and without it the browser blocks the frame. The required value names the app's own origin and Zoom's domains. In Express, Dmitri sets it like this:

```javascript
res.setHeader('Content-Security-Policy',
  "frame-ancestors 'self' zoom.us *.zoom.us"
);
```

The guide lists this header among those that Zoom's security review requires on all responses, so it belongs in middleware that covers every route.